# Decision guide: loading a plugin for one Claude Code session

When a plugin is needed for one session only, such as a trial before publishing, Claude Code can load it without installing it. The right mechanism depends on where the plugin lives and how the session starts.

| Situation | Use |
| :- | :- |
| The plugin is a local directory or `.zip` archive | `--plugin-dir <path>` |
| Several plugins sit together in one folder | `--plugin-dir <path>`, pointed at that folder |
| The plugin is a `.zip` archive at a URL | `--plugin-url <url>` |
| The session is started from the Agent SDK | The `plugins` option, the equivalent of `--plugin-dir` |

Both flags belong to the `claude` command and both may be repeated, but they differ in how they take multiple values. `--plugin-dir` accepts exactly one path per flag:

```bash
claude --plugin-dir ./my-plugin --plugin-dir ./other.zip
```

`--plugin-url` fetches each archive and allows either repetition or a single quoted value with spaces between the URLs:

```bash
claude --plugin-url "https://example.com/a.zip https://example.com/b.zip"
```

Check your organization's policy before relying on either flag. An administrator can turn them off with the managed setting `disableSideloadFlags`, which rejects `--plugin-dir`, `--plugin-url`, and also folders named in the `CLAUDE_CODE_PLUGIN_DIRS` variable. Under that setting the session does not start at all: Claude Code prints that the flag is disabled by your organization's managed settings and exits with code `1`.